# Planning note: a Claude Mythos project that writes its own refusal retries

A team wants to build on Claude Mythos and use fallback credit, the Messages API beta (`fallback-credit-2026-07-01`) whose token makes a retry on another model cheaper after a refusal. The platform is still undecided, so this note sets out the options.

**Outside AWS.** Claude Mythos 5.2 and Claude Mythos 5.1 are both listed on the Claude API, Microsoft Foundry (hosted on Anthropic), Claude Models on Google Cloud (Anthropic managed), and Claude Models on Google Cloud (Google managed). The other eight models are the same on all four: Claude Fable 5.2, 5.1 and 5; Claude Opus 5.6, 5.5 and 5; Claude Sonnet 5.6 and 5.5.

**On AWS.** Claude Mythos 5.2 is absent from every AWS list. Claude Mythos 5.1 appears on Amazon Bedrock alone. Amazon Bedrock (bedrock-runtime) lists no Mythos model, and neither does Claude Platform on AWS, whose eight models are Claude Fable 5.2, 5.1 and 5, Claude Opus 5.6, 5.5 and 5, and Claude Sonnet 5.6 and 5.5.

**Token binding.** Three platforms have no workspaces, so they tie the token to your caller identity: Claude Models on Google Cloud (Google managed), Amazon Bedrock, and Amazon Bedrock (bedrock-runtime). Two of the team's candidates fall in this group. If either is chosen, the design should send the retry under the identity that made the refused request.

**Outcome.**

- For Claude Mythos 5.2, choose among the four non-AWS platforms above.
- For Claude Mythos 5.1 on AWS, choose Amazon Bedrock and account for caller-identity binding.
- If Claude Platform on AWS is required, fallback credit is listed only for the Fable, Opus and Sonnet versions named above.